**Isn't Access Transparency an org-level switch? It came on for our main workspace, so the sandbox should be logged too, right?**

That assumption is mistaken. Access Transparency, which records `anthropic_access` events when someone at Anthropic views your data, turned on for the main workspace alone. With Enterprise Frontier Safeguards (EFS) or Enterprise Data Controls (in beta on Claude Platform), the automatic triggers, such as turning on EFS or attaching a customer-managed key, work one workspace at a time.

Your sandbox gets no records from the main workspace's setting. The exception is when Access Transparency is on for your entire organization, in which case the other workspaces get records as well. Otherwise, a sandbox that has had no trigger of its own produces no `anthropic_access` events in the Compliance API Activity Feed.